A museum's events assistant has to present the lecture series schedule to the board. The last version was a plain grid whose column titles scrolled out of view and whose totals she added up on a calculator.

When she asks Claude for a spreadsheet tracker, she can spell out the professional elements she wants: working formulas, color-coded cells, clear sections, frozen headers (title rows that stay visible while scrolling) and sortable columns. She can also describe a visual style for typography and color. For example:

```
Build me a tracker with formulas, color-coded cells, and clear sections.
The typography and color should look editorial and refined. Include
frozen headers, sortable columns, and working formulas.
```

To judge the result, she should download and open the spreadsheet file, since Claude's in-chat preview shows only the basic structure.